Secure Workload Access (SWA) is the SPIFFE implementation inside Secrets Manager from Idira, the company formerly called CyberArk. SWA assigns a workload a SPIFFE ID and issues it a JWT-SVID, short for SPIFFE Verifiable Identity Document in JWT form. The JWT-SVID is a short-lived JSON Web Token that carries the SPIFFE ID, and it is the credential that the workload presents when it federates to the Claude API.